**Support thread: admin sign-in with `ant` is refused**

**Question.** I have the admin role and want to manage our organization with the Claude Platform `ant` CLI. `ant auth login --profile admin --admin` fails with `This organization doesn't allow signing in without an API key`. What now?

**Answer.** `--admin` asks for the `org:admin` scope in addition to the scopes that any sign-in requests. When you get that message, rerun the setup with `--scope "org:admin"` in its place:

```bash
ant profile list
unset ANTHROPIC_API_KEY
ant auth login --profile admin --scope "org:admin"
export ANTHROPIC_AUTH_TOKEN=$(ant auth print-credentials \
  --profile admin --access-token)
```

There's a limit: a token obtained this way can manage the organization but can't call Claude.

**Follow-up.** The error mentions an API key. Why unset mine?

**Answer.** While `ANTHROPIC_API_KEY` is set, both the SDK and the CLI use it and pass over the token, so your `org:admin` token wouldn't be used. With the key unset, every call from that shell carries the token in `ANTHROPIC_AUTH_TOKEN`, no matter which profile (stored sign-in) is active.

**Follow-up.** Can I run this in my everyday terminal?

**Answer.** Keep a separate shell for administration, since `unset` and `export` change its environment variables. With the `--scope` token exported, that shell is sending a credential that can't call Claude.

**Follow-up.** Is `ant profile list` needed?

**Answer.** Yes, and it goes first. The asterisk in its output shows which profile is active now. The sign-in makes `admin` the active profile, and your other shells use it as well, so note the earlier name to switch back to it later.